A credential vault for agents needs a name that people can read, between 1 and 255 characters in length. When the vault is declared with the public beta Anthropic Terraform provider, that name goes in `display_name`, a String. Of all the arguments on the `anthropic_beta_vault` resource, it alone is required, while `betas`, `deletion_protection` and `metadata` can be left out.